**Incognito chats, Developer Mode, keep awake and location metadata**

An administrator deciding whether to allow incognito chats in Claude Desktop on 3P (third-party) uses `incognitoChatsEnabled`. Developer Mode is allowed through `developerModeEnabled`, and the keep awake option is allowed through `keepAwakeEnabled`. Location metadata is managed by `locationMetadataEnabled`. The four settings share the Capabilities category, and they can all be used with the Admin Console as well.